A connector added to Claude many months ago may not count as a custom connector for embedded sites, the websites that an MCP App loads in an `<iframe>` in its view. For a custom connector, meaning one added by URL, Claude asks the user to allow the declared origins where the feature is available. If Claude doesn't ask, remove the old connector and add it again.